**Q: We run `/claude-api latency-optimize` headless. What happens when the agent needs a decision from us? Can we count on the multiple-choice prompts?**

Don't count on them. Those prompts come from the `AskUserQuestion` tool, which presents decisions as structured questions with options, and it may not be available in headless runs.

The `latency-optimize` workflow in the Claude API skill has a fallback for this case: the agent asks one short question at a time. If you've told it not to wait, it states its assumption and carries on.

An assumption doesn't replace approval to spend, though. Nothing billed runs without your yes, so name a budget up front if you want unattended measurements. That budget covers every run inside it and nothing beyond it.